A developer named Devon has inherited a large Swift codebase from a colleague who left the team. He needs to see where a function is defined, find every place that calls it, and learn about errors while he edits rather than afterward. The Swift LSP plugin for Claude Code covers these needs for .swift files. It connects Claude Code to SourceKit-LSP, Apple's Swift language server, and enables several features. Jump-to-definition leads from a use of a symbol to the place where it is declared. Find references lists the places where a symbol is used. Real-time diagnostics report problems in the code as it changes, and code completion suggests how to finish what is being written. For Devon, jump-to-definition and find references address the navigation problem directly.